When a resting Claude Managed Agents session receives a new event, the agent starts working, and when it finishes it rests again. In status terms, that is a move from `idle` to `running` and back to `idle`. Two further values complete the set of four, `rescheduling` at the front and `terminated` at the end, giving the lifecycle `rescheduling -> running <-> idle -> terminated`.